**Four mistaken beliefs about Claude structured outputs, corrected**

Structured outputs is the feature that makes Claude's JSON conform to a supplied schema; strict tool use applies it to tools marked `strict: true`.

*"It is only production-ready on Anthropic's own API."* The feature is stable on the Claude API and also on Microsoft Foundry, Claude Platform on AWS, Amazon Bedrock, Amazon Bedrock (bedrock-runtime), and both the Anthropic managed and Google managed versions of Claude Models on Google Cloud.

*"Under zero data retention nothing at all is kept."* Zero data retention (ZDR) eligibility for structured outputs is qualified. Prompts and Claude's outputs aren't stored, but the JSON schema is cached for as long as 24 hours after it was last used. Restrictions apply to Covered Models. Strict tool use shares the grammar pipeline, so the same statement covers it.

*"Complexity limits are checked tool by tool."* On Claude Mythos Preview and models with version 5.5 or lower, such as Claude Fable 5.2, the limits apply to the sum over every strict schema in a single request. The cap on optional parameters, meaning those not listed in `required`, is 24. Four strict tools that each carry six optional parameters reach it together, although none looks complex when read alone.

*"Streaming looks the same on every model."* The size of the streamed pieces varies by generation. Claude 5.5 and earlier models, Claude Haiku 5.5 among them, stream structured outputs in smaller pieces than later models do, so observations made on one generation shouldn't be assumed for the other.